**Store's at about 9,500 memories. If I kick off dreaming tonight, will that same store have more room tomorrow?**

It won't. A dreaming session in Claude Managed Agents consolidates fragmented memory content into a separate, new output store and leaves the original unmodified. Your current memory store (a beta feature) will be just as close to the 10,000-memory limit afterward.

The benefit arrives once you finish the move yourself. Switch your sessions over to the output store, then retire the original by archiving or deleting it. Archiving makes it read-only and can't be undone, and deleting permanently removes it with all of its memories and versions. To free space inside the existing store instead, delete stale or redundant memories directly.